A second reviewing agent is what raises quality in a Claude Managed Agents (beta) dynamic workflow run; parallel reading and combining supply speed and coverage. The review is requested in the system prompt when a miss is costly, meaning the user stresses accuracy or completeness, or the job is a review, an audit or research:

```text
In a run, use one agent per contract. Then have a second agent review every contract, not only the flagged ones, and look for what the first one missed. Anything that fails review is redone and reviewed again.
```

Expect roughly one extra agent per item.